**Worked Example: An IT Admin Caps Effort in Claude Code**

Consider an IT administrator at a company with an Enterprise account. Developers there use Claude Code and choose their own effort level, and the administrator wants spend to stay predictable.

The administrator finds a matching entry in Anthropic's claude.com changelog. It is tagged for IT and admins, and Enterprise appears among its account types alongside Team and API. The entry announces that admins can now cap the effort level in Claude Code with the new `maxEffortLevel` setting, and it gives predictable spend as the reason for doing so.

Next comes placement. Claude Code accepts `maxEffortLevel` in two places:

1. At the top level of the settings.
2. Per model, under `modelSettings`.

Suppose the administrator cares mainly about one model that the developers use most. The per-model route fits that case, so the administrator sets `maxEffortLevel` for that model under `modelSettings`. Had the aim been a cap not attached to any single model, the top level of the settings would have been the place for it.

Afterward, a developer using that model decides that a task calls for an effort level below the cap. The developer selects the lower level, which remains allowed. The setting marks the maximum, as its name suggests, and Anthropic's entry says that users keep the ability to pick a lower level. The administrator has controlled the top of the range, and the choice among levels beneath it stays with the developers.